`/pdf-viewer:sign` is a command of the PDF Viewer plugin, which Anthropic publishes in the GitHub repository anthropics/knowledge-work-plugins. It adds a visual signature or a set of initials to a PDF by placing an image annotation on the page. The result is a picture of a signature, not a certified or cryptographic digital signature. Its argument hint names two inputs, the document and the signature image:

```
argument-hint: "[path-or-url] [signature-image-path]"
```